Three people start at a marketing agency next week and one designer is leaving. Dmitri, the people operations coordinator, has to get requests to IT for both the arrivals and the departure, and then keep track of them.

Onboarding and offboarding each have their own tools in the Freshservice plugin for Claude. The Claude marketplace listing names three for onboarding: `createOnboardingRequest`, `fetchOnboardingRequests` and `fetchOnboardingRequestForm`. It names three for offboarding: `createOffboardingRequest`, `fetchOffboardingRequests` and `fetchOffboardingRequestTickets`.

Both sets include a tool to create a request and a tool to fetch requests. They differ in the third tool: onboarding has one for fetching the request form, while offboarding has one for fetching the tickets of an offboarding request. Dmitri's new hires correspond to `createOnboardingRequest`, and the departing designer to `createOffboardingRequest`.